A developer at a fitness-tracking company halted her own report-writing agent after it produced odd output. The platform team, seeing the same alert, then sent a pause of their own with the server API key. She has fixed the problem and finds that she can no longer resume the agent.

Pause ownership on a self-hosted Claude Managed Agents server explains this. The server API key counts as an administrator. When an administrator pauses an agent that a non-administrator had already paused, the pause passes to the administrator. Under the built-in roles, a pause set by an administrator can be lifted only by an administrator.

She isn't one, so being the agent's creator doesn't help here. She asks an administrator, or someone who holds the server API key, to unpause the agent.